**Q: Anything I need to prepare before configuring support contacts on Claude Enterprise?**

Yes: the groups. Support contacts are the members allowed to open tickets with Anthropic's human support team, and you designate them by selecting groups. Before you configure the setting, make sure the groups you want to designate already exist in organization settings. There are two ways to get them there. Groups can be synced from your identity provider through SCIM, or they can be created manually. Once the groups are in place, a Primary Owner or Owner can select them in the Support contacts section so that their members receive human support.